First drafts of pitches, memos, models, reports, and decks can be generated so that they match a team's format and make use of the team's prior work. Banking, investing, and advisory teams get this from Hebbia, the Claude-powered financial services AI platform, whose Claude Marketplace listing files the capability under the heading "Work product".